**Our tracing backend only takes so much data. When I create a Claude OpenTelemetry destination through the Admin API, how do I tell it the content size, and is the number in MB like the Console field?**

The API field is in bytes. In the request that creates the telemetry destination (the saved OTLP endpoint that receives Claude API spans), set `traces.max_content_bytes` to a size that your observability platform accepts.

The spelling depends on the SDK language:

| Language | Field |
| --- | --- |
| C#, Go | `Traces.MaxContentBytes` |
| Java, PHP | `traces.maxContentBytes` |

The Console's counterpart is **Maximum content size in MB**, which appears when **Span content** is **Full content** and caps the content sent in each span.